The "March 2026 Authorization Change" is one of three key gotchas that the zoom-meeting-sdk-web skill flags for the Zoom Meeting SDK for Web, which embeds Zoom meetings in web applications. The skill, part of the partner-built Zoom plugin for Claude, states the rule in one line: "Apps joining external meetings need OBF or ZAK tokens". OBF and ZAK are the two token types that it names for this authorization requirement, and the condition applies to apps that join external meetings.